Farah writes shared skills and commands for her team, which uses Claude Code through Microsoft Foundry. Several of them name a model family in their frontmatter, and she had considered hard-coding versions so that a skill wouldn't run on a different Sonnet than the conversation around it.

The short family name already handles this. Claude Code 2.1.354 (December 21, 2026) changed skills and commands that declare `model: opus`, `sonnet` or `haiku` to use the session's version of that family. The change covered three providers: Amazon Bedrock, Google Cloud's Agent Platform and Microsoft Foundry.

So Farah can keep a line like this in a skill or command:

```yaml
model: sonnet
```

On those providers, a teammate whose session has Sonnet 5.6 gets Sonnet 5.6 for the skill, and one whose session has Sonnet 5.5 gets that version.